# The `Your context window is full` card in Claude Desktop on 3P

`Your context window is full` is a card that Claude Desktop on third-party (3P) shows when Claude Code reports `Prompt is too long · automatic compaction failed: …`. It means that a session attempted compacting, which shortens a conversation by summarizing it, and the request for the summary failed. In the Claude tab, the card adds `Couldn’t compact this conversation to free up space. Try again, or start a new session.`